**Standards-compliant titles and multi-select enums in MCP**

Moving away from the non-standard `enumNames` property toward JSON Schema-compliant patterns, and letting an enum accept several selections where it had accepted one, were proposed together in a single Model Context Protocol (MCP) document. Single-choice schemas stayed, with multi-select schemas introduced beside them, and validation against the JSON specification was carried out on the new definitions. The proposal responsible was SEP-1330, dated 2025-08-11. Because it preserves the design as accepted, later protocol changes have to be looked up in the MCP specification and its changelog.